**When Organization API endpoints were added**

Support for Organization API endpoints entered the Anthropic C# SDK's package for Amazon Bedrock in late August 2026. The release that reported it was dated 2026-08-26 and carried the version number 0.13.0 of Anthropic.Bedrock. A C# project still on 0.12.0 or lower uses a build from before that support was listed.